**Rules developers can't quietly edit**

Ben administers Macs and Windows laptops at an engineering firm that runs Claude Code through Google Cloud's Agent Platform. He once shared config snippets in chat, and developers changed them within a day. He wants policy that ordinary users can't rewrite.

Claude Code reads managed settings, the organization's policy, from an operating-system location on each platform:

```
macOS:   com.anthropic.claudecode   (plist)
Windows: HKLM\SOFTWARE\Policies\ClaudeCode
```

These two locations suit Ben for two reasons. They work with any API provider, so his Google Cloud setup is no obstacle. They also resist tampering, because writing to them requires admin privileges. In Claude Code's priority order they rank high, just below server-managed settings. This mechanism covers macOS and Windows only, so a Linux machine would need another route, such as the file-based `managed-settings.json`.